**Q: Our customer will host their EFS bucket and prefers a different AWS Region from where we plan to create their Bedrock project. Is that okay?**

The Regions should match. With Enterprise Frontier Safeguards (EFS) on Amazon Bedrock, the S3 bucket and KMS key go in the Region where your platform will create that end customer's Bedrock project. If the project will be in `us-east-1`, the bucket and key are created there too. This holds whether you or the end customer holds them, so settle the Region together before anything is created.

During setup, whoever holds the bucket also configures S3 event notifications for two prefixes, `review-cases/` and `review-notices/`. The holder of the bucket and key reviews Safety Cases, and these notifications ensure that none goes unnoticed.